Building a weekly report, a marketing analyst lists an Asana project's tasks and gets little more than titles. He needs to know who owns each task and where it sits on the board.

Asana API responses are compact, holding only `gid`, `name` and `resource_type`, unless the request passes `opt_fields`. The asana-api skill's reference in Anthropic's claude-tag-plugins repository describes it as a comma-separated list with dot-notation for relations and an `(a|b)` group operator. The `gid`, an object's string identifier, is always present.

On a GET, he appends it to the query string:

```
GET /projects/{project_gid}/tasks?opt_fields=name,assignee.name,memberships.section.name
```

On a POST or PUT, it is nested under an `options` object beside `data`. While he inspects replies by eye, `opt_pretty=true` indents the JSON, but it is meant for development only.